Even a class focused on camera control supplies bodies for unrelated required video callbacks in the Zoom plugin's Meeting SDK example. Apart from the camera control and video order callbacks, seven are left empty: `onUserVideoStatusChange`, `onSpotlightedUserListChangeNotification`, `onHostRequestStartVideo`, `onActiveSpeakerVideoUserChanged`, `onActiveVideoUserChanged`, `onUserVideoQualityChanged` and `onVideoAlphaChannelStatusChanged`. All of them are members of the video event interface the example derives from, `IMeetingVideoCtrlEvent`. Two stubs look like this:

```cpp
void onActiveVideoUserChanged(unsigned int userid) override {}
void onVideoAlphaChannelStatusChanged(bool isAlphaModeOn) override {}
```